**Getting a structured vendor evaluation**

An operations team that wants a supplier assessed on cost, risk, performance and fit, with a recommendation at the end, can get one from a slash command in Anthropic's Operations plugin. The plugin lives in the anthropics/knowledge-work-plugins repository on GitHub, and the command is `/vendor-review`. Whatever follows the command is its argument, and the hint `"<vendor name or proposal>"` shows that either the name of the vendor or its proposal will do.

```
/vendor-review $ARGUMENTS
```